**"What's new in Claude Opus 5.6": its baseline model**

"What's new in Claude Opus 5.6" is a page in Anthropic's Claude Platform documentation, found at platform.claude.com/docs/en/models/opus-5-6/whats-new-opus-5-6. It presents Claude Opus 5.6 through its changes from Claude Opus 5.5, so Claude Opus 5.5 is the point of comparison. Model IDs, limits and prices appear on a different page, the Claude Opus 5.6 overview.